# Worked example: checking a slide deck narration with text-only questions to Claude

A narration is a text version of a slide deck that Claude writes while viewing the PDF. In this Claude Cookbook example (Anthropic Python SDK, `MODEL_NAME = "claude-sonnet-5-5"`), Claude narrated Twilio's Q4 2023 deck. The narration prompt had told it that some viewers are vision-impaired and would not know a number unless it was spoken, and it asked for excruciating detail on each page's visual elements and numbers.

**Step 1: extract.** `completion` is the response text and `narration_response` is the full message.

```python
import re

match = re.search(r"<narration>(.*?)</narration>", completion.strip(), re.DOTALL)
if match:
    narration = match.group(1)
else:
    raise ValueError(f"No complete <narration> block found (stop_reason={narration_response.stop_reason!r}).")
```

When the error reports `'max_tokens'`, the output was truncated and the narration call needs a higher `max_tokens`.

**Step 2: ask without the PDF.** As a sanity check, the prompt assigns a role and tags the two inputs.

```python
question = "What percentage of q4 total revenue was the Segment business line?"
prompt = f"""You are an expert financial analyst analyzing a transcript of Twilio's earnings call.
Here is the transcript:
<transcript>
{narration}
</transcript>
Please answer the following question:
<question>
{question}
</question>"""
messages = [{"role": "user", "content": [{"type": "text", "text": prompt}]}]
response = client.messages.create(model=MODEL_NAME, max_tokens=8192, messages=messages)
```

**Step 3: read the result.** The sample answer takes Segment revenue of $75 million and total Q4 revenue of $1,076 million, divides them to get 0.0697, and reports approximately 7%. Both figures came from the narration alone, since the message has no `document` block.

In text form the deck is ready for any text-only workflow, such as vector search. The Cookbook's own verdict on narration quality is pretty good but far from perfect.